**Questions and answers: locations, sites and past calls in Zoom Phone**

These answers cover Zoom Phone API endpoints listed in the Phone reference of the partner-built Zoom plugin, which lives in Anthropic's knowledge-work-plugins repository. Paths are relative to `https://api.zoom.us/v2`.

**Which endpoint lists tracked locations?**
The operation is `listTrackedLocations`, a GET on `/phone/metrics/location_tracking`. It belongs to the Dashboard tag.

**Is real-time location the same endpoint?**
No. Real-time location has two GET endpoints of its own under `/phone/metrics/emergency_services/`. For IP phones, the path ends in `realtime_location/devices` and the operation is `listPhoneRealtimelocation`. For users, the path ends in `realtime_location/users` and the operation is `listUserRealtimeLocation`.

**What else sits under the emergency services prefix?**
Four more GET endpoints bring the total to six. Their endings are `default_emergency_address/users`, `detectable_personal_location/users`, `location_sharing_permission/users` and `nomadic_emergency_services/users`.

**Where are metrics for past calls?**
A GET on `/phone/metrics/past_calls` lists past call metrics. Its operation ID is `listPastCallMetrics`, and it is also a Dashboard operation.

**How is the Dial by Name Directory of one site managed?**
A site is named in the path by its `siteId`, and three methods share that path:

```http
GET    /phone/sites/{siteId}/dial_by_name_directory/extensions
POST   /phone/sites/{siteId}/dial_by_name_directory/extensions
DELETE /phone/sites/{siteId}/dial_by_name_directory/extensions
```

The GET lists the users in that site's directory (`ListUsersFromDirectoryBySite`). The POST adds users to it (`AddUsersToDirectoryBySite`), and the DELETE removes users from it (`DeleteUsersFromDirectoryBySite`).

**Which scopes do these calls need?**
Scope names are defined per operation, and the Zoom API Hub operation page gives the exact scopes for each.